A Claude Sonnet 5.5 request captured with thinking type `"between_tools"` cannot take the preserved-thinking control object as it stands, since that type rejects `block_binding`. On Claude Fable 5.2 the obstacle is different: type `enabled` draws a 400. For Messages API models that check replayed reasoning against the conversation that produced it, the combination that works is the `thinking-binding-controls-2026-08-01` beta header, the `block_binding` object, and thinking type `adaptive`.